An engineering manager keeps a runbook for outages: edit the config, point everyone at another region, restart. She wants that switch to happen without her.

The Claude apps gateway does it when `gateway.yaml` lists more than one entry under `upstreams`, the places inference can go. Entries may differ by region, account, or provider. The gateway tries them in order and moves to the next on a response that fails over. Upstreams sharing a provider each need a distinct `name:`.

```yaml
upstreams:
  - name: bedrock-east
    provider: bedrock
    region: us-east-1
    auth: {}
  - name: bedrock-west
    provider: bedrock
    region: us-west-2
    auth: {}
  - name: anthropic-fallback
    provider: anthropic
    auth:
      api_key: ${ANTHROPIC_API_KEY}
```

Before she ships the third entry, she should know that failing over between cloud providers, or to the direct Anthropic API, changes which agreement, geography, and other terms govern the request.